Revenue, user count, headcount, compute, model category and the size of the affected population can each serve as the threshold at which an AI law applies. A separate question is which roles the law covers, whether provider/builder, deployer, distributor or user, and which sectors it carves out. These two questions are labeled applicability thresholds and scope in the research framework of reg-gap-analysis, a skill in the ai-governance-legal plugin of Anthropic's anthropics/claude-for-legal repository.